A data analyst asks Claude Code to pull in a web page and then upload her results to a claude.ai project. On her work computer neither tool is available, and she asks why.

Her organization deployed Claude Code's HIPAA settings example, `settings-hipaa.json` from the anthropics/claude-code repository, which aims to limit how session content can leave a developer's computer. Its `permissions` block blocks these tools, which send content off the computer: WebFetch, Projects (file uploads to a claude.ai project), SendUserFile, ShareOnboardingGuide and Artifact.

The same block does two more things. It keeps Claude's own file reads and edits out of credential files and folders, and it removes bypass permissions mode. Her own settings file can't undo the blocks, because the example also sets `allowManagedPermissionRulesOnly`, which ignores developers' allow, ask and deny rules.